**The `version` key in a subagent entry**

`version`, inside an entry of `subagents.predefined_agents`, pins a specific version of the agent that a lead delegates to in Claude Managed Agents (beta):

```python
{"type": "agent", "id": agent.id, "version": agent.version}
```

Moving the lead to a newer release of a subagent means updating the lead agent so that its list references that version. An entry sent without `version` resolves to the subagent's latest version at the time the update sends the list. Updating the subagent's definition and nothing else has no effect on the lead, which continues with the version it pinned.